A team that already has Claude Platform workspaces and Developer API keys in use may want to put only some traffic under Enterprise Frontier Safeguards (EFS) without disturbing that setup. Adding a new workspace accomplishes this: the workspaces that existed before stay the same, and so do their keys. EFS, which is in beta, provides Zero Data Retention to eligible organizations and takes effect for a whole workspace, which is why partial use calls for a separate one.